A consultant who builds applications for a federal client wants to use Claude on Google's cloud and wonders which Google offering is the entry point for government work. It is Assured Workloads. According to Anthropic's April 2, 2025 announcement, federal agency employees and contractors can access Claude models on Vertex AI through Google Cloud's Assured Workloads, which provides enhanced security and compliance controls designed for government workloads. The consultant configures Assured Workloads for FedRAMP High, a level under the federal program that standardizes cloud security assessment, or for DoD Impact Level 2 (IL2). Anthropic also invited customers to contact its team for guidance on integrating Claude into federal client applications while complying with FedRAMP and DoD security requirements.